**When a summary built in the background breaks thinking blocks**

Some apps keep summarization off the critical path: they prepare the summary separately and substitute it into the history afterward. On Claude models with preserved thinking, such as Opus 5.5 and later, the Claude API checks that each replayed thinking block still follows the conversation that produced it. Every turn produced above the point of the swap fails, because the history its reasoning was bound to has been replaced. The name for this scheme is background compaction, and a client-side implementation cannot be made append-only unless the `compact-2026-09-04` beta is used.